**Q: I'm writing a script to chart results from a multi-stage MCP Inspector load test. Where do the per-level numbers live in the output, and are the top-level figures just the last stage?**

The top-level figures are not the last stage. In the summary of a stepped MCP Inspector load run, which runs consecutive stages at rising levels through `--load-steps` or `--load-ramp`, the top level holds totals across every stage.

Per-level numbers are in an added `stages` array, which has one full summary for each stage that ran. Each entry also carries `stage`, `stepBy` and `level`, so your script can label every point on the chart. Don't assume one entry per requested level: any early stop ends the run, and only the stages that ran appear.